A legal assistant reuses an old letter and nearly sends it with the previous recipient's name still in the greeting. He wants a reusable version in which the parts to replace are obvious.

Step three of the Template Creation Guide handles this by defining variables, meaning placeholders filled in at each use. The guide is in the legal-response skill of Anthropic's Legal Productivity Plugin (knowledge-work-plugins repository). It separates what changes with each use, such as names, dates and specifics, from what stays the same, such as legal requirements and standard language. It calls for clear variable names in double braces, with `{{requester_name}}`, `{{response_deadline}}` and `{{matter_reference}}` as examples.

The skill's example data subject request template uses two of them:

```
Dear {{requester_name}},
```

```
We will respond substantively by {{response_deadline}}.
```

The surrounding words stay fixed, and the name and date are supplied each time.